**Q: My NCR came back blocked from Claude for Manufacturing because of a missing requirement. Did the run fail?**

No. The plugin's ncr-writeup skill treats a nonconformance report (NCR) blocked on a missing requirement as a normal outcome. Its requirement-citation reference says that blocking is the skill doing the one thing it exists to do, which it describes as "refusing to record a nonconformance against nothing." In place of a document that would not survive an audit, you get back a specific, answerable question. In the reference's surface finish example, the question is whether the characteristic is uncontrolled on that feature or the requirement lives somewhere Claude cannot see, and the NCR stays blocked until someone confirms which.